"Your notes say to tick a box before **Continue**, but I never saw one," a junior admin at a garden-design software firm tells a colleague. She was registering an AWS KMS key in the Claude Console, following notes written for claude.ai.

Nothing was skipped. Both products make you confirm, with a checkbox, that you have read the documentation on customer-managed encryption keys (CMEK), but they ask at different moments. Claude Enterprise places the checkbox in the **Add key** dialog, after the **Display name** and **AWS KMS** choices and ahead of **Continue**. Claude Platform waits until you attach the key to a workspace: select the key under **Encryption key**, click **Save**, tick the box, then click **Confirm**.

Adding on Enterprise and attaching on Platform both can't be undone; the key can't be removed or replaced afterward.